**Questions from a new user of Claude in Amazon Bedrock**

*I have been asked to get our project going with Claude in Amazon Bedrock. Where should I go first?*

Go to the Amazon Bedrock console. Visiting it is how you get started with Claude, Anthropic's family of models, in Amazon Bedrock.

*I am in the console. What do I do to be able to use the Claude models?*

Ask for them. In Amazon Bedrock you obtain access to Claude models by requesting Claude model access, and you make that request in the Amazon Bedrock console.

*So the place where I start and the place where I request access are the same?*

Yes. The Amazon Bedrock console serves both purposes: it is the entry point for Claude in Amazon Bedrock, and it is where the request for Claude model access is made.

*A colleague is joining the project and wants the short version. What do I tell him?*

Tell him that for Claude in Amazon Bedrock he should visit the Amazon Bedrock console and request Claude model access there. A blog post also walks through that request step by step, if he would like to follow along.